On a Sunday night, a middle-school Spanish teacher realizes her class needs vocabulary practice on Monday and something to take home afterward. She has no budget for new materials and little time to build an exercise.

The Quizlet plugin in the Claude marketplace addresses teachers directly. Quizlet turns a prompt, file or notes into flashcards inside Claude, so she can start from her word list or simply ask for a set on the unit's topic. The listing then describes two steps for someone teaching a class: first review the flashcards, then turn the set into an activity.

By the listing's account, that activity is free, can be used in class or assigned for home, and takes seconds to create. The review step comes first, so she reads through the cards before her students see them.